Forgetting a required field in a Claude API request is normally caught by the Anthropic Java SDK at the moment the object is built. Builders such as `MessageCreateParams.builder()` check that each required body parameter or property has been set. A deliberate omission needs `JsonMissing.of()`, and only some required parameters allow it. With every required value in place, the build succeeds:

```java
MessageCreateParams params = MessageCreateParams.builder()
    .maxTokens(1024L)
    .addUserMessage("Hello, Claude")
    .model(Model.CLAUDE_OPUS_5_6)
    .build();
```

When one of them is simply left unset, `build()` throws an `IllegalStateException`.